Dr. Okafor, who teaches veterinary science, opens a chat and types a broad question about AI and education, giving no background about herself or her aims. She wants a conversation grounded in her field.

The exercise "Exploring AI's Impact on Your Curriculum", in Claude Academy's course on teaching AI Fluency, gives her a setup to follow:

1. Start a conversation with Claude, or continue one from previous lessons.
2. Provide the transcripts from the course.
3. Share her teaching and disciplinary context, and explain that she is analyzing AI's impact on her specific discipline.
4. Say that she will be creating a position paper that articulates her perspective on these changes.

After supplying the transcripts, she might write: "I teach second-year veterinary science. I'm analyzing AI's impact on this discipline and will write a position paper on it."